Before comparing in-house results with Anthropic's per-language figures for Claude Haiku 5.5, Sonnet 5.6, Opus 5.6 or Fable 5.2, a developer should know how those figures were produced. Effort was set to `max` with adaptive thinking, and prompting was zero-shot. Unanswered questions and those stopped by safety classifiers did not count, with a ceiling of 1.7 percent excluded per score. The test was Global-MMLU, which carries the Massive Multitask Language Understanding (MMLU) set into 42 languages.